**Can cURL sign a Bedrock request without a helper script?**

*Years ago I computed AWS signatures by hand in bash. Please tell me I don't need that to call Claude.*

cURL does the signing with its `--aws-sigv4` option. For Claude on the `bedrock-runtime` endpoint in `us-west-2`, pass `"aws:amz:us-west-2:bedrock"` to it, give the access key ID and secret to `-u` joined by a colon, and add two headers:

```bash
curl https://bedrock-runtime.us-west-2.amazonaws.com/model/us.anthropic.claude-opus-5-6/invoke \
  --aws-sigv4 "aws:amz:us-west-2:bedrock" \
  -u "$AWS_ACCESS_KEY_ID:$AWS_SECRET_ACCESS_KEY" \
  -H "x-amz-security-token: $AWS_SESSION_TOKEN" \
  -H "content-type: application/json" \
  -d '{
    "anthropic_version": "bedrock-2023-05-31",
    "max_tokens": 1024,
    "messages": [{"role": "user", "content": "Hello, world"}]
  }'
```

The session token travels in `x-amz-security-token`, and `content-type` is `application/json`. The signing string ends in `bedrock`, although the hostname begins with `bedrock-runtime`.